Two friends are building a podcast show-notes generator over a weekend. One codes on a MacBook and the other on a Linux desktop, and both want to call Claude from their own machines without passing a key around.

Each of them needs the `ant` CLI, the command-line tool used to sign in to the Claude API with a Claude Console account. One install command works on macOS, Linux and Windows Subsystem for Linux (WSL):

```bash
curl -fsSL https://platform.claude.com/install/ant.sh | sh
```

The MacBook owner already manages her tools with Homebrew, so she can pick the macOS Homebrew route instead:

```bash
brew install anthropics/tap/ant
```

Her friend on Linux uses the curl command. With the tool installed, each runs `ant auth login`, which stores an access token on that computer for the workspace they select.